Claude Cowork, although built for non-coding knowledge work, can understand code files. Anthropic describes the coverage as "Pretty much any programming language". Its named examples are Python (.py), JavaScript (.js), TypeScript (.ts), React (.jsx, .tsx), Java, C/C++, Go, Rust, Ruby, PHP, SQL and shell scripts, and the list is left open-ended.